The compiler reports mismatched types in Darnell's Rust service. He wrote one helper function for his organization's callback addresses. It accepts what comes back when he fetches or edits an address, but it rejects what comes back when he registers a new one.

The mismatch reflects how the Anthropic Rust SDK types organization webhook endpoints in the beta resource `client.beta().organization().webhooks()`. Creating an endpoint returns a different type from reading or changing one.

`create(WebhookCreateParams)` calls `POST /v1/organizations/webhooks` and returns `BetaNewOrganizationWebhookEndpoint`. By contrast, `retrieve(WebhookRetrieveParams)` sends `GET` and `update(WebhookUpdateParams)` sends `POST` to `/v1/organizations/webhooks/{webhook_endpoint_id}`, and both return `BetaOrganizationWebhookEndpoint`.

Darnell should handle the `create` result in code written for `BetaNewOrganizationWebhookEndpoint`, and keep his existing helper for the `BetaOrganizationWebhookEndpoint` values from `retrieve` and `update`.